`group.context_window` appears in each row of the Claude API's Get Cost By Dimension response (`GET /v1/organizations/analytics/cost`, in beta). It names the context-window pricing tier of the row's usage or cost and takes one of two values: `"0-200k"` or `"200k-1M"`. Unless `context_window` is listed in `group_by[]`, the field is null. Even in a grouped report it can be null on rows that have no context-window tier, code execution being one example.